`rbac_group_ids` is an optional body parameter of Create Invite (`POST /v1/organizations/invites`), a beta organization endpoint of the Claude API. It is an array of strings holding the RBAC group IDs to assign to the user when the invite is accepted, with a maximum of 100 items. A non-empty array is accepted only for a Claude Enterprise organization with RBAC groups, and the key making the request must carry the `write:rbac_groups` scope.